The `windows-install` step of Anthropic Sandbox Runtime (srt) provisions three things on a Windows machine: the `srt-sandbox` local user account, the `sandbox-runtime-users` local group, and a machine-wide Windows Filtering Platform (WFP) filter set keyed on the `srt-sandbox` SID. The account gets a random password, stored DPAPI-encrypted in `HKLM\SOFTWARE\sandbox-runtime`. Because that location is machine-wide, fleet installs running as SYSTEM work, and when one user rotates the password, the copy that other users read is updated.